What has to be configured before Claude can be given the memory tool from a Java program? On the tool's builder, nothing. One line on the request adds the tool, with no settings, and the request stays on `client.messages()` because the feature is not in beta:

```java
.addTool(MemoryTool20250818.builder().build())
```

The class in that line, `MemoryTool20250818`, belongs to the Anthropic Java SDK package `com.anthropic.models.messages`.